**Checking an organization's AWS profile and base URL in Claude Code**

To see which AWS profile a console-managed organization chose, or how that organization's sign-in relates to your own `ANTHROPIC_BASE_URL`, run this command in Claude Code:

```
/status
```

Those rows were added on December 3, 2026, in version 2.1.336, for organizations managed in Anthropic's Enterprise Admin Console. That version also stopped passing an organization-set `ANTHROPIC_BASE_URL` to credential helpers, managed MCP servers and managed hooks.